**Q: I've managed most Claude Enterprise access through groups, so I figured I could turn skills on for engineering and off for everyone else the same way. Where's the per-group toggle?**

That toggle doesn't attach to a group. Whether members can create and use skills is an organization-wide setting, one of a handful that sit above your groups. Finer control comes from custom roles: a role's Create skills capability decides who can build skills, and its sharing capabilities decide who can share them. To limit authoring to certain people, use a custom role. Groups do matter for distribution, since a skill bundled into a plugin (a package of skills and other components that installs at once) can be assigned to a specific group so that only that group sees it.